The release checklist at an auto-parts shop has one test for sample tool calls: send a request and see whether it errors. The shop's part finder constrains codes with a regular expression, and a mistyped sample sailed through.

```json
{
  "name": "find_part",
  "description": "Find a part by its code",
  "input_schema": {
    "type": "object",
    "properties": {"code": {"type": "string", "pattern": "^[A-Z]{2}[0-9]{4}$"}},
    "required": ["code"]
  },
  "input_examples": [{"code": "br12"}]
}
```

`input_examples` is the tool-definition field that shows Claude sample inputs. The Claude API usually returns a 400 for an invalid example, but not always; for instance, it may not check when the schema uses `pattern`. An accepted request is therefore no proof that the examples are right.

Developers should validate every entry against the tool's `input_schema` themselves. Such a check flags `br12` here, and the developer replaces it with `BR1200`.